`propagators` is the array option of `CompositePropagator`, a class from `@opentelemetry/core`. In OpenTelemetry tracing for the Anthropic TypeScript SDK, the array lists both W3C propagators: an instance of `W3CTraceContextPropagator` and an instance of `W3CBaggagePropagator`. The composite is then registered globally, and the SDK uses it to send the `traceparent` and `baggage` headers.

```typescript
const composite = new CompositePropagator({
  propagators: [new W3CTraceContextPropagator(), new W3CBaggagePropagator()],
});
propagation.setGlobalPropagator(composite);
```

`propagation` is imported from `@opentelemetry/api`.